**Q: Claude keeps adding a friendly explanation around the code, and my automated syntax scores are low. What should I change?**

Tighten the instructions in the prompt you are evaluating. A code grader, the programmatic check in a prompt evaluation, expects output that contains only the requested format and can be parsed or compiled, so explanatory text works against you. Making the prompt more specific gets better results from it. Add lines such as these:

```
* Respond only with Python, JSON, or a plain Regex
* Do not add any comments or commentary or explanation
```

The first line limits Claude to the three formats your validators handle. The second rules out the extra material, covering comments, commentary, and explanations alike.